Developers who would rather not supply and run file and bash tools themselves can leave that work to Anthropic in Claude Managed Agents. The environment type for this is `cloud`. There, a call to `bash` or `write` from `agent_toolset_20260401` is executed by Anthropic on the container belonging to the session. Calls to the toolset's two web tools take a different route: Anthropic's servers carry out `web_search` and `web_fetch`, whichever environment type is in use.